The Anthropic Software Directory Policy excludes Software that uses AI models to generate images, video, or audio from Anthropic's Directories for Claude, unless Anthropic expressly permits it in writing. The exclusion covers video generation models (text-to-video, extension, editing, video-to-video, audiovisual generation), audio and voice models (speech-to-speech, text-to-speech, music), and image models that are not purely design focused. Only design-focused image software that exclusively creates visual aids is permitted, such as slides, diagrams, charts, UI mockups, logos, or other design assets. Its developer must not offer standalone image generation as a service in Anthropic's products.